At a used-bicycle marketplace, a Python script loops over new listing descriptions every evening and makes one request to Claude per listing to check for prohibited content. The developer wants one request to cover the whole group.

The Claude API can moderate an entire batch in a single `client.messages.create` call. The prompt carries two things: the messages to evaluate and the unsafe content categories. In this condensed Python SDK function, `client` is the API client:

```python
def batch_moderate_messages(messages, unsafe_categories):
    unsafe_category_str = "\n".join(unsafe_categories)
    messages_str = "\n".join(
        [f"<message id={idx}>{msg}</message>" for idx, msg in enumerate(messages)]
    )
    assessment_prompt = f"""Determine the messages to moderate, based on the unsafe categories outlined below.
<messages>
{messages_str}
</messages>
<categories>
{unsafe_category_str}
</categories>
Respond with ONLY a JSON object listing the violations."""
    return client.messages.create(
        model="claude-haiku-4-5-20251001",
        max_tokens=2048,
        messages=[{"role": "user", "content": assessment_prompt}],
    )
```

All the listings travel inside one user message. This approach reduces costs where real-time moderation isn't necessary, as with an evening review.